**Reaching chat and recording from a Zoom Video SDK React app**

Advanced features such as chat and recording are accessed through the underlying Zoom Video SDK client, even in an app that handles joining and participant lists with React hooks like `useSession` and `useSessionUsers`. The client comes from the core package:

```tsx
import ZoomVideo from '@zoom/videosdk';

const client = ZoomVideo.createClient();
const chatClient = client.getChatClient();
const recordingClient = client.getRecordingClient();
```

According to the Zoom plugin's React hooks reference in anthropics/knowledge-work-plugins, mixing the two is an intended use, because operating next to `@zoom/videosdk` is part of the design of the React SDK, `@zoom/videosdk-react`.